A language-tutoring app asks an agent for practice exercises and shows the replies as they come. Now and then the first reply never appears. The developer's code posts the student's request first and begins listening afterward.

That order creates a race condition in Claude Managed Agents (beta). A session event stream gives real-time updates as the agent works, but it delivers only events emitted after the stream opens. Anything emitted between the send and the opening is missing from it. Opening the stream first closes the gap, as in this Python SDK code:

```python
with client.beta.sessions.events.stream(session.id) as stream:
    client.beta.sessions.events.send(
        session.id,
        events=[
            {
                "type": "user.message",
                "content": [{"type": "text", "text": "Write five verb exercises"}],
            },
        ],
    )
    for event in stream:
        print(event.type)
```

The send now happens while the stream is already open.